A game studio's producer needs every bug report in one project to say which platforms it affects, and she wonders what kinds of accounts her staff could have. She is reading the Canopy build plan, `prompts/canopy/BUILD_PLAN.md`, from Anthropic's archived repository anthropics/riv2025-long-horizon-coding-agent-demo. It specifies a JIRA-like project management app.

Custom fields answer the first need. Each has a required `projectId`, so it belongs to a single project. Its `type` is `text`, `number`, `date`, `select`, `multiselect` or `user`. The `select` and `multiselect` types draw on `options`, a list of strings. A platform field would therefore be a `multiselect` with the platform names in `options` and the boolean `isRequired` set to true. For accounts, each user's `role` is one of `admin`, `member` or `viewer`.